**I figured the Kubernetes version only matters for a redeploy, and restoring a backup sidesteps it. Our self-hosted Claude Managed Agents sandboxes run on Google Kubernetes Engine and we're heading back to 0.16.x.**

The method makes no difference here. When your sandboxes run on Google Kubernetes Engine (GKE), you should return to 0.16.x or earlier only if the cluster is still on GKE 1.35. The condition holds for both rollback methods: redeploying the old release on the migrated database, and restoring the database backup.

Check the cluster's GKE version before you plan anything else. If it has moved off 1.35, don't roll back to 0.16.x or an earlier release by either route.